Private-looking hostnames cannot be filtered on the Claude Managed Agents web tools, whether the aim is to permit them or to forbid them. A name like `wiki.internal` or `printer.local` fails validation because of its ending, and so do hosts under `.localdomain`, `.localhost` and `.invalid`. One-word names (`intranet`, `localhost`) fail as well, along with bare TLDs and registry suffixes (`com`, `co.uk`). Remove such values before putting a list into `blocked_domains` or `allowed_domains` for `web_fetch` or `web_search`, or the request gets a 400 `invalid_request_error`.